A publishing editor at a research firm received charts from three analysts, each in different colors and typefaces, several with no indication of where the data came from. The chart style guidelines in the initiating-coverage report template, part of the equity-research plugin in Anthropic's `anthropics/financial-services` repository, give her a short standard to send back. The color scheme stays consistent throughout the report and draws on 3-5 brand colors. Fonts are professional ones, with Arial, Calibri or similar named as examples. Every chart carries clear labels and legends, and each one has a source citation at the bottom. She picked four brand colors and Calibri, then returned any chart that lacked a legend or a source line for correction.